# Forum thread: "`cd` is forgotten between bash calls"

**Question.** I'm running Anthropic's Python orchestration mode example for the Claude API, the multiagent fan-out script that uses `claude-opus-5-6`. I start it from my home folder. One bash call ran `cd ~/shop-api`, and the next call's `ls` listed my home folder again. Is the API losing state?

**Accepted answer.** The API never held that state. The tool is declared as `{"type": "bash_20250124", "name": "bash"}`, with no `description` or `input_schema` because Anthropic defines it, but your own script executes the commands. For clarity, the example starts a fresh subshell for every call instead of keeping the persistent session that the `bash_20250124` contract describes, so a `cd` lasts for one call.

Each command starts in `os.getcwd()`. Launch the script from inside `~/shop-api` and it will work on that project. Remember that there is no sandbox: commands get the permissions of the process you launched.

**Follow-up.** Now I only see a file called `sample.py`.

**Reply.** `DOC_TEST_MODE` is set in your environment. It swaps in a temporary directory containing a small Fibonacci fixture, removed on exit. Unset it.

**Follow-up.** Would a restart change anything?

**Reply.** Look at the handler:

```python
def handle_bash_block(block) -> tuple[str, bool]:
    if block.input.get("restart") is True:
        return "Shell restarted.", False
    command = block.input.get("command")
    if not isinstance(command, str) or not command:
        return "bash error: no command was provided.", True
    return run_bash(command)
```

`restart` is tested first and simply returns a success message. Only then does it reject a missing, empty or non-string `command` and pass valid ones to `run_bash`, the function that executes them. A production agent should back the tool with a long-lived shell so that working directory, environment and `restart` behave as documented.